**The Sign in again button in Claude Desktop (Claude for Government)**

Sign in again is the button that restores a Claude Desktop session connected to Claude for Government after it has ended from inactivity. The agency sets how long that inactivity period is. Selecting the button opens the browser, the user finishes signing in there, and the app reconnects. Chats stay on the computer.